Before letting a contractor connect Claude to the company's localization work, an engineering lead has two questions. What will Claude be able to see? And could it push something live without anyone agreeing?

For the General Translation connector, which links Claude to the AI localization platform General Translation, the answers come from how access is set up. The contractor signs in with their own General Translation account and approves the access Claude gets. Claude can only reach the organizations and projects that account can, so if the contractor's account reaches one project, Claude is limited to that project too. On the second question, the connector's tools that publish content or change files ask for confirmation before they run.